A real estate app has Claude build a valuation workbook for each property. The developer had planned to ask the agent to paste the workbook's contents into a chat reply and rebuild the file from that text.

Claude Managed Agents (beta) already has a way to hand over the file. The workbook is produced as an outcome, a deliverable defined with a `user.define_outcome` event and graded against a rubric, and the agent writes it to `/mnt/session/outputs/` (a directory that self-hosted sandboxes lack). Once the session is idle, the app fetches the deliverable through the Files API with `scope_id=session.id`. This is the same mechanism used for ordinary session outputs.

The header needs attention: `files.list` needs the `managed-agents-2026-04-01` header in order to use `scope_id`. The SDK's automatic setting of that header covers `client.beta.sessions.*` calls.